Any organization on Claude Platform on AWS can ask for higher rate limits by contacting its Anthropic account representative or Anthropic support. For some, that is the required route: those with customer-managed encryption keys (CMEK) on, a Zero Data Retention (ZDR) arrangement, or HIPAA readiness enabled. They see **Contact sales** in the Claude Console or get an error on send, even when the IAM principal has `ListAccountRateLimitIncreaseRequests` and `CreateAccountRateLimitIncreaseRequest`. Their message should carry the details otherwise entered in the **Request higher limits** form.